**Our Fusion connection is down today. Does the rfq-to-quote skill in Claude for Manufacturing just stall at the design step?**

No, the quoting chain completes. Step 7 of the rfq-to-quote skill is the design step, where Claude normally builds an internal estimating model of the customer's part in Fusion. When Fusion is not connected, step 7 changes shape and reports this in one line on the internal sheet: "Fusion not connected — no model built." Claude then offers a hand-entered feature list or skips the step. Lacking Fusion never halts the chain at step 7. It does still halt at Gate 3, the checkpoint at step 8 where an estimator reviews and confirms what the line will be priced from.